A language-learning app's conversation-practice agent runs on a cluster, and its developer has just switched `logging.format` to `json` in the values file. Saving the file changes nothing on the running servers.

Applying a settings change to self-hosted Claude Managed Agents on Kubernetes takes three commands. Start in the top directory of the installed release's archive, not a newer one:

```bash
helm upgrade cma-server kubernetes/server/chart --namespace cma-server --wait
kubectl -n cma-server rollout restart deployment -l anthropic.com/role=server
kubectl -n cma-server rollout status deployment -l anthropic.com/role=server --timeout=5m
```

Add to the first command every values file and `--set` value that the servers use now, because Helm can drop any that are left out. The second command restarts the servers. The third reports the result, and a failure there should be fixed right away.